Dele, a freelance developer, is copying the Vercel self-hosted sandbox quickstart from `anthropics/claude-quickstarts` into a client's project. He wonders which deployment settings he has to carry over so that the webhook handler gets its time allowance and can find the script it uploads to each sandbox.

Both settings live in the quickstart's `vercel.json`. The first is `maxDuration: 60`, which applies to the webhook function, `api/webhook.ts`. The second is `includeFiles`, which makes the runner source ship with the function. That matters because the function uploads `runner/runner.mjs` into every Vercel Sandbox it creates and starts it there detached. Startup also takes time inside the function: `Sandbox.create()`, `writeFiles()` and `npm install` run for 15 to 25 seconds before it responds. Dele keeps both entries when he moves the code.